**`python3.13` worked nicely for me in a Claude Managed Agents cloud sandbox, so I expected Node and Ruby to have version-numbered commands too. Is it the same pattern everywhere?**

It isn't; the method depends on the language. In cloud sandboxes for Claude Managed Agents (beta), each extra Python version is run by its own command, such as `python3.12`. Node.js and Ruby work by switching the current shell, which you do by sourcing a script:

```bash
python3.12 script.py   # Python: call the version by its command
source use-node-24     # Node.js: switch this shell to Node.js 24
```

For Ruby, source the `use-ruby-*` script that matches the version you want; those scripts are on `PATH`. Without a switch, `node` runs Node.js 22 and `ruby` runs Ruby 3.3.